Lena, a freelance mobile developer working at a client's office, tries to install Claude Code and the installer stops with `Could not resolve host`. She then tests the download server directly, and the terminal returns to the prompt with nothing printed:

```bash
curl -sI https://downloads.claude.ai/claude-code-releases/latest
```

Silence here is not success. Empty output from this check means the connection failed, and so does `Could not resolve host` or a connection timeout from the Claude Code installer. Three causes are worth checking. The client's corporate firewall or proxy may be blocking `downloads.claude.ai`, the host the installer downloads from. Regional network restrictions may apply, in which case Lena can try a VPN or an alternative network. TLS/SSL issues are the third possibility.